**Reusing a refresh token**

*With other OAuth providers I've reused one refresh token for ages. Same deal with Claude Platform OAuth's Linked billing?*

No, and reuse here has a real penalty. A Linked billing refresh token, which you exchange for a customer's new access and refresh tokens, works once. The sole allowance is one repeat within 30 seconds of the first use, meant for recovering a response you lost.

Send it again later than that and the customer's connection ends. The connection is the record tying their Claude organization to one of your user profiles, and you'd have to link the customer again. Always refresh with the newest refresh token you received. The service is in beta, so behavior can change.